A small function named `make_url()` sits at the heart of a farm-equipment troubleshooting bot written in Python. It glues a project, a location, and a workspace into a long address, and a neighboring function attaches Google credentials by hand. Both have had typos.

For Claude Models on Google Cloud (Anthropic managed), the SDK provides a dedicated client that covers both jobs. `AnthropicGoogleCloud` resolves the developer's Google credentials, and it builds the base URL from the project, location, and workspace ID. The address that the helper was assembling has this form:

```text
https://claude.googleapis.com/v1/projects/{project}/locations/global/workspaces/{workspace}/invoke
```

The Python package is installed with `pip install -U "anthropic[google_cloud]"`. The client takes the project from `ANTHROPIC_GOOGLE_CLOUD_PROJECT` and the workspace from `ANTHROPIC_GOOGLE_CLOUD_WORKSPACE_ID` when those environment variables are set. The client is in beta.